**I'm an organization owner in Claude for Government. Reset usage limits is unavailable on the Users page, and I can't create or edit seat tiers anymore. What changed, and can I change it back?**

Both symptoms match **Let organizations manage their own seat tiers** being turned off. This Admin Console setting on the **Config** page is on by default, and it lets organization owners create and edit self-managed seat tiers on the Tiers page, alongside the Anthropic-managed ones. While it is off, the **Reset usage limits** action on the Users page is unavailable too.

You can't switch it yourself. Organization owners see the setting as read-only, and only tenant administrators can change it, so ask one of them.